Fast mode was turned off for third-party (3P) deployments in Claude Desktop v2.9939.2, released on 2026-09-24. From that version, both Code sessions and Cowork sessions start Claude Code with fast mode disabled. The `/fast` command changed along with it and reports that fast mode is not available.